**Do I need paging logic for both plugin calls when I work with Claude Tag Bundles?**

Only for one of them. The Plugins API, where you look up your organization's plugin IDs, hands them back as a paginated list, so your code has to walk the pages to see every ID. Get Bundle Plugins answers a different question: what a single Bundle holds. It returns that whole list in one response, without pagination.

Check availability before you depend on either call. The Claude Tag API is in beta and limited to Claude Enterprise organizations, and an organization that has HIPAA readiness enabled can't use the Plugins API.